Dalia runs a small skincare shop and has just generated a short creator-style ad with Claude's help. She wants the spoken words to appear on screen as part of the picture itself.

The quickdesign skill in the anthropics/claude-plugins-community repository tells Claude to add burned-in captions to UGC (user-generated content) ads as a step after generation, using the QuickDesign CLI:

```bash
quickdesign video subtitle ./final.mp4 -o ./final-subbed.mp4 --wait
```

The command uses the fal-ai/workflow-utilities/auto-subtitle endpoint. That endpoint runs ElevenLabs ASR (automatic speech recognition) on the video's actual audio, which gives word-level timing, and then renders styled captions with libass. The text therefore comes from what is really said in Dalia's clip. The skill describes the result as "accurate, customizable, no hallucination."